Comparing a new Claude Messages API request with the one before it requires some record of the earlier request, yet Anthropic keeps neither its raw prompt text nor Claude's output for the job. When a request carries the `diagnostics` object, and only then, the API briefly saves hashes and token-count estimates under the response `id`, confined to that organization and workspace and serving no other use. Cache diagnostics calls this record a fingerprint.